**Roof inspection findings and a permissive default**

Pilots at a drone inspection company dictate what they see, and Claude turns it into a report with a list of findings. The company's existing schema sets `additionalProperties: true` on each finding so that inspectors can attach whatever they like.

That setting has to change for structured outputs in the Claude API, which hold Claude's response to a JSON schema. The keyword `additionalProperties` controls whether an object may carry unlisted keys. Structured outputs require it to be `false` on all objects, and any other value is unsupported. The rule applies to the outer report and to the objects inside the array:

```json
{
  "type": "object",
  "properties": {
    "findings": {
      "type": "array",
      "items": {
        "type": "object",
        "properties": {"area": {"type": "string"}, "note": {"type": "string"}},
        "additionalProperties": false
      }
    }
  },
  "additionalProperties": false
}
```

Free-form remarks go into the declared `note` field.